**Q: We wrote one fallback credit routine and plan to reuse it on every platform and in every mode where we run Claude. Safe?**

Verify that before you ship it. Fallback credit on Claude Platform depends on a credit token that some refusals carry, and redemption happens through a retry that meets certain matching conditions. The handling of that redemption is specified separately for each mode and for each platform, which means a result observed in one setup doesn't establish the behavior in another. List the modes and platforms that your routine will run in, then compare each against the Fallback credit redemption reference, which covers how every mode and platform handles it.